A lawyer reviewing a vendor contract needs the breach-reporting deadline for a jurisdiction that her research database barely covers. She worries that the assistant will quietly supply a number from memory.

The dpa-review skill in Anthropic's claude-for-legal privacy-legal plugin has a rule called "no silent supplement." If the configured legal research tool returns few or no results for a breach window, transfer-mechanism requirement, subprocessor-change rule or any other floor, Claude is told to report what was found and stop. It must not fill the gap from web search or model knowledge without asking. It states the result count and the tool, notes the thin coverage, and offers four options:

1. Broaden the search query.
2. Try a different research tool.
3. Search the web, with results tagged `[web search — verify]`.
4. Flag as unverified and stop.

The reason given is that a lawyer decides whether to accept lower-confidence sources.